**If my script polls the Compliance API, how do its own requests get attributed in the log? Does the kind of key change that?**

The kind of key makes no difference to the actor type. In the Activity Feed, Compliance API calls produce `actor.type` `api_actor` for both Compliance Access Keys (`sk-ant-api01-...`) and Admin API keys (`sk-ant-admin01-...`). The same actor type covers requests to the Claude API made with a customer-issued API key, so `api_actor` alone doesn't mean the request came from your script. Its key fields are `api_key_id`, `ip_address`, and `user_agent`. The separate `admin_api_key_actor` type is for an admin managing users, invites, workspaces, or API keys with an Admin API key.